A team can start group setup in Claude Enterprise with two of the six prerequisites still open. One concerns what to call the Claude groups: settling this is simple while no groups exist yet, and a later rename costs only a resync. The other concerns the person required for the contract and for decisions about spend, who doesn't have to be named until those spend decisions arrive. These two items are the naming convention and the billing owner.